**Variables in a prompt template**

"Variables," in the Claude Cookbook notebook "Generate synthetic test data for your prompt template" (August 16, 2024), are the placeholders in a prompt template that get filled in later. Each one is written in double curly braces. The notebook's opening example contains two of them, `thing1` and `thing2`:

```
Here's some things I want you to analyze:

{{thing1}}

{{thing2}}

These things are [description of things]. Please read them carefully and [do some task].
```

The aim is a prompt that behaves well for many different possible values of these variables.